Counts, cell metadata and gene metadata are the three things a dataset must supply before scvi-tools can use it, according to Anthropic's Bio-Research plugin. Its scvi-tools data preparation reference requires the counts to be raw integers, which may be stored sparse, and places them in either `adata.X` or `adata.layers["counts"]` of the AnnData object. The cell metadata DataFrame is `adata.obs`, and the gene metadata DataFrame is `adata.var`.

```python
# Store raw counts in a layer
adata.layers["counts"] = adata.X.copy()
```